"Do I have to learn a set of commands for this?" asks a theater stage manager. The opening date has shifted, his production schedule needs new dates, and the crew needs the revised document. He has little time to study a new tool.

The Zoom Canvas listing on the Claude marketplace answers that users describe what they need to Claude. Its wording is: "From updating project plans to sharing team content, just describe what you need and keep work moving." The two example uses it names, updating project plans and sharing team content, are close to the stage manager's two jobs. After connecting Zoom Canvas to Claude, he would explain the schedule change in his own words and then say who on the crew should receive the document.